Field operators who need a safety protocol, a maintenance procedure or a technical specification can ask for it on the spot at one carbon removal company, because Claude is integrated into its Slack. Anthropic's case study lists this under field operations support and describes it as instant access to operational knowledge for workers at Charm Industrial.